**Getting past the 15-minute timeout**

Local sessions in Claude Desktop's Code tab, the ones that run on your own machine, carry a 15-minute timeout. It comes from Desktop assigning `900000` to the environment variable `API_TIMEOUT_MS`, and a value of your own doesn't change it there. The route to a longer limit is the Claude Code CLI. Once it is installed, define `API_TIMEOUT_MS` in your shell with a larger number and launch `claude` from the terminal:

```bash
export API_TIMEOUT_MS=2700000   # 45 minutes
claude
```